Claude Opus 4.7 prompts carry over well to Claude Opus 4.8: the newer model performs well on them without changes. The part of an upgrade that calls for active experimentation is the effort parameter, which tunes intelligence against token spend through the levels `low`, `medium`, `high`, `xhigh` and `max`. Effort is likely to be more important for Claude Opus 4.8 than it was for any prior Opus model.